Balances, accounts, blocks, transactions and signatures are the five Solana items that appear in the tool names of one Claude marketplace plugin. In that order, the listed tools are `solana_get_balance`, `solana_get_account`, `solana_get_block`, `solana_get_transaction` and `solana_get_signatures`. They are the Solana portion of BlockchainQuery, which the Pocket Network Foundation offers as a free public good and which gives Claude live blockchain data across 60+ networks.